**Pull request: per-platform capability flags for our Claude admin CLI (Python)**

*What changes.* Our tool offered every Admin API command on every platform. This table, our own configuration, now hides commands that a platform doesn't offer.

```python
OFFERED = {
    "aws": {"workspaces", "cmek_external_keys", "telemetry_destinations",
            "usage_cost_analytics"},
    "google_cloud": {"usage_cost_analytics", "legacy_usage_report"},
}
```

*Claude Platform on AWS.* Four groups of endpoints work, and they are the four listed. Commands for members, workspace members, invites, API keys and rate-limit reports are hidden. The `validate-key` command is hidden too: no external-key validate endpoint exists on AWS, and a customer-managed encryption key (CMEK) is validated when it is attached to a workspace. The help text adds that the Claude Console can also register and attach keys.

*Claude Models on Google Cloud (Anthropic managed).* Most Admin API endpoints are not offered. The workspace and CMEK commands now print a pointer to the Claude Console, where workspaces are managed and keys are registered, verified and attached.

*Reports.* Usage and cost analytics (beta) is enabled in both rows. The legacy reports split unevenly. Google Cloud keeps `GET /v1/organizations/usage_report/messages` and lacks the legacy cost report, while AWS has neither one. The legacy reports are not in the SDKs, so the usage command still uses raw HTTP.

*For reviewers.* Please check that no AWS code path still calls `GET /v1/organizations/cost_report`.